The Transports Working Group of the Model Context Protocol (MCP) meets regularly, once a week. Its current meeting time and the details for joining are published at meet.modelcontextprotocol.io. The group works on MCP transport bindings and transport-adjacent protocol architecture, and its WG Leads decide meeting logistics and scheduling autonomously, so the site is the place to check the time currently in effect.